The competitive-brief skill in Anthropic's Marketing plugin builds a six-part profile for each competitor. The first part, the company overview, gives a one-sentence positioning of what the company does, its target audience, indicators of size or stage, and key recent developments. The remaining five parts are messaging analysis, product/solution positioning, content strategy, strengths and weaknesses.